**Q: New here and I don't use a terminal. In Cowork I got this: "Your organization has disabled API key authentication · Sign in again with your claude.ai account". Where do I do that?**

You do it in the Claude Desktop app itself. That particular ending, "Sign in again with your claude.ai account", is the form of the Claude Code error shown in sessions run by the Desktop app, for example the Code tab or Cowork. The first half tells you that your Console organization's admin turned off API key authentication, so the API rejects the key being sent. Sign in again from the app with your claude.ai account. The message requires Claude Code v2.1.169 or later.